**Data isolation and skill ownership at Brainlabs**

Brainlabs handled security and governance for its Claude Cowork deployment cautiously and in stages, according to Anthropic's case study. Data at the media agency stays isolated by design, because a skill, a custom extension of Claude's capabilities, only pulls what the person running it is already authorized to access. Every skill also has a designated owner who reviews and approves changes before they go live.